A customer-managed key on Claude Platform encrypts an organization's data using a key that the organization holds in its own key management service. It works in two setups. One is Enterprise Frontier Safeguards (EFS), the beta Zero Data Retention offering for eligible organizations, which writes encrypted data to the organization's own bucket. The other is Anthropic-managed storage, where the key is an option under Enterprise Data Controls.